**When to use the Readiness page in Claude for Government**

The Readiness page in the Claude for Government organization admin portal lists what an organization needs before members can use Claude. An organization owner normally works through it once, at the time the organization is first set up. After that, the cue to come back is a notification dot on the **Settings** menu. The dot appears when a required step is unfinished.